For months, the automated jobs at a knitting-pattern marketplace have run on a credential belonging to one employee. A developer wants the jobs to have an identity of their own and wants Anthropic to recognize tokens that GitHub Actions issues.

Claude Platform's Admin API covers both. A service account is the non-human identity, and a federation issuer describes who signs the incoming tokens. In Python:

```python
sa = client.beta.organization.service_accounts.create(name="inference-worker", organization_role="developer")
issuer = client.beta.organization.federation.issuers.create(
    name="github-actions",
    issuer_url="https://token.actions.githubusercontent.com",
    jwks={"type": "discovery"},
)
```

Both calls need an `org:admin` OAuth token, which the default SDK client reads from `ANTHROPIC_AUTH_TOKEN`. Service account and issuer endpoints reject API keys, and the SDK uses the API key when `ANTHROPIC_API_KEY` is set as well. The developer keeps `sa.id` and `issuer.id`, since the federation rule created next refers to both.